# A planning conversation: redirecting a Claude Fable agent during a session

Two engineers are building a research agent on Claude Fable 5.1 and want operators to add instructions while a session runs.

**Ines:** In Managed Agents the agent's own `system` field cannot change during a session. How do we add a rule halfway through?

**Tomas:** With a mid-conversation system message. We send a `system.message` event, and it applies to that turn and all later turns.

**Ines:** We have AWS accounts. Is Amazon Bedrock (bedrock-runtime) an option?

**Tomas:** It supports Claude Fable 5.2, 5.1 and 5, but only through the Messages API, using InvokeModel. Claude Platform on AWS is the one of the two that offers Managed Agents for this feature. What bedrock-runtime adds is Claude Mythos 5.2 and Claude Mythos 5.1, and Claude Platform on AWS lists no Mythos model.

**Ines:** Which models does Managed Agents cover there?

**Tomas:** Ten, matching that platform's Messages API list: the three Fable models, Claude Opus 5.6, 5.5, 5 and 4.8, Claude Sonnet 5.6 and 5.5, and Claude Haiku 5.5.

**Ines:** And if we later run on Google or Microsoft?

**Tomas:** Claude Models on Google Cloud (Google managed) and Microsoft Foundry (hosted on Anthropic) share a list of 13 models that includes all three Fable versions. Both list the Messages API only, so we would append a `role: "system"` message to `messages` and not send an event. Microsoft Foundry (hosted on Azure) lists no Fable model.

**Ines:** So Claude Fable 5.1 with Managed Agents on Claude Platform on AWS fits the plan.